**Q: MCP server is slow to boot and Claude Code times out on it. Fix?**

Raise the `MCP_TIMEOUT` environment variable when you launch Claude Code. It is the setting to increase when a Model Context Protocol (MCP) server times out while starting. For example:

```
MCP_TIMEOUT=120000 claude
```

Mind the unit: the value is in milliseconds, so `120000` means two minutes. Writing `120` in the belief that it counts seconds would give the server only 120 milliseconds. Choose a number that covers how long your server actually takes to start.